An agent's `system` field in Claude Managed Agents is fixed for the length of a session. When a developer needs to give the running agent a new system instruction, one that covers the current turn and every turn after it, the instruction travels as an event. That event is `system.message`. Usage differs from the Messages API, where the same goal is met by adding a message with `role` `"system"` to the `messages` array.